An admin at a translation agency has lost track of the secret for a key that a document pipeline uses to call Claude. She plans to look the key up programmatically, read its full value and paste it into a new deployment.

That won't work on Claude Platform. The Admin API's key management endpoints, such as List API Keys and Retrieve API Key, return a partly hidden hint of a key's secret. They never return the secret itself, so a script built on them can't recover a usable key.

To get a key she can deploy, she creates one on the API keys page in the Claude Console (`platform.claude.com/keys/api-keys`). She chooses its expiration at creation, since it can't be changed afterward, and stores the new key in a secrets manager.